**`events.stream`: reading a Claude Managed Agents session over SSE in Python**

The `stream` method under `client.beta.sessions.events`, part of the beta namespace of the Anthropic Python SDK, takes a `session_id` and delivers that session's events over server-sent events (SSE). What it returns is used as a context manager, so the call goes in a `with` statement, and an ordinary `for` loop over the stream yields one event at a time. Each event has a `type` that the loop can branch on.

```python
with client.beta.sessions.events.stream(session_id=session.id) as stream:
    for event in stream:
        print(event.type)
```

A stream can fail or end early, so a complete client reconnects until the turn is over.